Suppose a setup script must register an observability platform's OTLP endpoint so that the Claude API exports OpenTelemetry spans to it. Which credential should the script carry for this Admin API call? API keys are the wrong choice, because Console Admin API keys are rejected for destination changes in every case and other keys are rejected by default. A person can work through the `ant` CLI after signing in as an admin. The other accepted credential is an `org:admin` token for an admin-role service account.